Lena Sørensen invests in young companies and keeps hearing two opposite views on who will create the next useful AI products: career programmers, or veterans of fields such as farming and logistics. She is collecting arguments for the second view and wants to credit each one properly.

One argument she can cite comes from Code with Claude. Jason Tangen of the University of Queensland gave a talk there called "What happens when domain experts can finally build". The talk was billed as explaining "why the next wave of AI products will come from people who've spent decades understanding the problem." The billing tied this to the meeting of deep domain knowledge with AI-native tooling. In her notes, Lena records it as a prediction from the billing of Tangen's talk, with his name, his university and the title.